**How do I delete a Bundle credential with the Python SDK, and where's the ID in the result?**

With the Claude Tag API, a beta limited to Claude Enterprise organizations, pass the credential's ID and the ID of the Bundle that holds it to `delete`:

```python
import anthropic

client = anthropic.Anthropic()

deleted = client.beta.organization.claude_tag.bundles.credentials.delete(
    "apc_01SvpyRQK3nN6eH9uhRA7n1q",
    bundle_id="capp_011CZkZjLP1cWxj5EtMmdgbq",
)

print(deleted.bundle_credential_id)
```

The deleted credential's ID comes back in `bundle_credential_id`. Other SDKs spell it differently: `bundleCredentialId` in Java, `bundleCredentialID` in PHP, and `BundleCredentialID` in C# and Go. This works for any credential that isn't read-only, and your Enterprise Admin API key needs the `write:claude_tag` scope.